**Q: I came across `ServiceAccountTarget` while reading about federation rules in the Claude API. What is it for?**

`ServiceAccountTarget` is an object in the Claude API's federation rules that binds to a fixed service account, identified by its ID. The service account is a set one that you name by ID. It does a different job from `FederationRuleMatch`, another object in the same federation rules API, which decides whether an incoming JWT (JSON Web Token) qualifies. Federation rules themselves are managed under `/v1/organizations/federation_rules`, where every endpoint requires an OAuth access token with the `org:admin` scope and Admin API keys are not accepted.